**`MissingDependencyError` in the Anthropic Python SDK**

`MissingDependencyError` is the error that the Anthropic Python SDK raises when code needs an extra that is missing. An extra is a user-facing optional dependency, declared under `[project.optional-dependencies]`. The error names the install command that fixes the problem, in this form:

```sh
pip install anthropic[<extra>]
```

The `[dependency-groups]` table is different: it is for development only.